Moving a Claude Sonnet 5.5 workload from one cloud platform to another may or may not change the model string in the code. Going from the Claude API to Microsoft Foundry, Claude Platform on AWS, or either the Google managed or the Anthropic managed version of Claude Models on Google Cloud needs no edit, because each uses `claude-sonnet-5-5`. Going to Amazon Bedrock means switching to `anthropic.claude-sonnet-5-5`. For Amazon Bedrock (bedrock-runtime), the string becomes `global.anthropic.claude-sonnet-5-5`.